**SSE MCP servers and custom ripgrep configuration in Claude Code 2.0.30**

SSE MCP servers were enabled on the native build of Claude Code in version 2.0.30, released on October 30, 2025. Custom ripgrep configuration went the other way in that release: support for it was removed. The removal resolved an issue in which Search returned no results and config discovery failed.